# Worked example: from directory to pull request in Claude Code 2.1.206

A developer named Priya ran Claude Code 2.1.206, released July 9, 2026. Her repository had two git remotes, `origin` and `fork`, and its `remote.pushDefault` value was `fork`.

**Changing directory.** She typed `/cd` and started entering a path. Claude Code offered directory path suggestions, a feature that 2.1.206 added to `/cd` to match the behavior of `/add-dir`.

**Entering a worktree.** Her feature branch was checked out in a git worktree, a second checkout, that she had created beside the project folder. She asked Claude to work there. Because the location was outside the project's `.claude/worktrees/` directory, `EnterWorktree` asked for confirmation, as it had begun doing in 2.1.206. She approved.

**Pushing.** With the edits finished, she ran:

```text
/commit-push-pr
```

The `git push` to `fork` was auto-allowed. Version 2.1.206 had widened the command's allowance from `origin` alone to include the repository's configured push remote. That remote is the one in `remote.pushDefault`, or the sole remote when a repository has only one configured.

**Checking on follow-up work.** Later, a background session pushed another commit to the pull request, which by then already existed. Priya opened agent view with `claude agents` and found the PR linked from that session. The link came from version 2.1.205 (July 8, 2026), which covered sessions that edit, merge, comment on or push to an existing PR. The row showed a colored state word and a classifier-written headline where earlier versions had displayed raw tool call text.